The firmware group that Dmitri leads has agreed on a house style: commits made with AI help carry a generic note and a generic co-author, pull request descriptions stay free of extra text, and no session links appear. So far a reviewer has been tidying this up manually.

One object in Claude Code's `attribution` setting, which controls what Claude Code adds to commits and pull requests, handles all three rules:

```json
{
  "attribution": {
    "commit": "Generated with AI\n\nCo-Authored-By: AI <ai@example.com>",
    "pr": "",
    "sessionUrl": false
  }
}
```

The `commit` string replaces the commit attribution with the team's wording. The empty `pr` string removes the pull request attribution. Setting `sessionUrl` to `false` drops the session link. The key is valid in any settings file, so Dmitri places it in the project's `.claude/settings.json`.